**Why a teammate can't see the figures from a chat**

A postdoc attaches a spreadsheet of assay readings to a Claude Science chat and gets back three plots and a summary table. He tells a teammate to take a look, assuming that everything lands in a common folder, but she finds nothing.

In Claude Science, the files that a user attaches and the figures, tables, and other files that Claude makes are stored on Anthropic's servers with the chat. Anthropic encrypts these files in transit and at rest. They aren't shared with other members unless the user shares them, which explains why the teammate sees nothing. The postdoc has to share them for her to see the plots.

On Team and Enterprise plans there is a separate route of access: the organization may be able to reach the files through data exports.